A team lead is preparing for a one-on-one with an engineer who just finished a rough on-call week. He wants a list of what she actually handled, and he goes looking for a PagerDuty call that returns one person's activity.

That call does not exist. The endpoint reference of the `pagerduty-api` skill in Anthropic's `claude-tag-plugins` repository states that the PagerDuty API has no per-user log-entries endpoint. The way to see what a user did has two steps. First, list the account-wide log entries over a time window:

```
GET /log_entries
```

The `since` and `until` parameters set that window, in his case the on-call week. Second, filter the results client-side, in his own script, keeping the entries whose `.agent.id` matches the engineer's ID.